**Decision guide: what to change when a Claude Agent SDK agent falls short**

Anthropic's September 29, 2025 article "Building agents with the Claude Agent SDK" recommends testing an agent once it has been through the agent loop (gather context, take action, verify work) a few times. In Anthropic's view, the best route to improvement is a careful look at the agent's output, failures above all, while putting yourself in its shoes: "does it have the right tools for the job?" The article then matches symptoms with changes to consider.

**The agent misunderstands the task.** Key information might be missing. Consider altering the structure of your search APIs so that what the agent needs to know is easier to find.

**The agent fails at the same task repeatedly.** Consider adding a formal rule in your tool calls that identifies and fixes the failure. This fits Anthropic's broader position that the best feedback consists of clearly defined rules for an output, followed by an explanation of which rules failed and why. Its email agent example has two such checks: whether the address is valid, with an error thrown if it is not, and whether the user has previously emailed that recipient, a check whose outcome is a warning.

**The agent cannot fix its errors.** Consider giving it more useful or creative tools so that it can approach the problem differently.

**Performance varies as you add features.** Build a representative test set, based on customer usage, for programmatic evaluations, also called evals.

The first three remedies are framed as questions for the developer to ask while judging whether the agent is well equipped, and the fourth is given as direct advice.